While tracing her research assistant's logs, a graduate student named Lina notices that every step pauses until the previous tool answers. She wonders whether she misconfigured something or whether this is simply how tool calls work.

The pause is expected. Without async tools, Claude waits for the result of every tool call before it continues. Async tools, which Anthropic launched on December 9, 2026 for Claude Opus 4.8 and newer models, change that arrangement. The developer's application can tell Claude that a result is coming later, and Claude can then move on to other work. The signal comes from the application, so Lina's code is the part that tells Claude a result is pending and sends that result once the tool has finished.